A developer whose Flutter app built on the Zoom Video SDK cannot join a session, fails to initialize, handles event callbacks inconsistently or shows unreliable media controls has a checklist to work from. The same checklist addresses platform-specific problems, the Android compile error `ZoomVideoSDKDelegate not found`, and ADB connection trouble with physical devices. It is the Common Issues guide in the Video SDK skill of the partner-built Zoom plugin for Claude, found in the GitHub repository `anthropics/knowledge-work-plugins`.